The Analytics page in Claude Enterprise, reached from the user menu or at claude.ai/analytics, is the fastest way to get a read on an organization. It displays weekly active users, seat utilization, top connectors, total spend (MTD, QTD and YTD, meaning month, quarter and year to date), spend by model, and a leaderboard of the top 10 users by spend. Product-specific views break down activity for chat, Claude Code, Cowork and Claude Design.